# Decision guide: EFS or Enterprise Data Controls

Enterprise Frontier Safeguards (EFS, in beta) and Enterprise Data Controls both give an organization control over its Claude data. Start with storage, then check the workload.

**Where should Sealed Safety Data live?** If the answer is storage you own, that is EFS, and the result is Zero Data Retention (ZDR): Anthropic does not retain your prompts and responses. EFS is for eligible organizations using Claude's most capable models, and it also has your own people review Safety Cases. If the workspace is staying on Anthropic-managed storage, that is Enterprise Data Controls. On Claude Platform, a customer-managed key and the option to turn off Anthropic Human Review remain available there.

**Does the traffic contain protected health information (PHI)?** Then an EFS workspace is ruled out. Your Business Associate Agreement (BAA) doesn't cover EFS, and EFS isn't HIPAA-eligible.

**Do you want EFS for only part of your traffic?** On Claude Platform, there is no per-model switch. Once a workspace has EFS, all its requests to all models fall under it, even models without a data retention requirement. Split the traffic across separate workspaces, and select the workspace by API key or workspace ID.

**Will you run Claude Managed Agents?** Check whether your EFS workspace is one that allows sessions. Even where it does, Anthropic stores session data, including prompts and responses, so sessions are neither ZDR-eligible nor covered by EFS.